**Defining a persona once for many runs**

A model, system prompt and toolset don't need to be redefined for every run of a managed agent on Claude Platform. They are described a single time as an agent, and many later sessions (individual runs) can use that same agent. In the Anthropic Python SDK, the call that does this lives in the beta namespace and is `client.beta.agents.create`:

```python
import anthropic

client = anthropic.Anthropic()
agent = client.beta.agents.create(
    name="Line Counter",
    model="claude-opus-5",
    system="You are a helpful agent that completes small file tasks.",
    tools=[{"type": "agent_toolset_20260401", "default_config": {"enabled": True}}],
)
```

The `tools` entry enables Anthropic's bundled file, bash and web tools.